Anneliese administers Claude for a group with several organizations, and the head of one subsidiary has asked for a list of only that subsidiary's projects. She has been fetching everything and deleting rows by hand.

The Compliance API's List projects endpoint, `GET /v1/compliance/apps/projects`, has an optional query parameter for this: `organization_ids[]`, an array of strings. It accepts an organization's `org_...` ID or its organization UUID, so either form she has on file works. Being an array, it can carry more than one organization in a request.

If she doesn't know the subsidiary's identifier, she enumerates the IDs first with `GET /v1/compliance/organizations`, picks the one she needs, and supplies it in `organization_ids[]` on the projects request.